**Decision guide: computer use in the CLI, computer use in Desktop, or another Claude Code feature**

Computer use means that Claude operates a graphical interface: it opens apps, clicks, types and looks at the screen. It's the broadest and slowest way for Claude to reach an app, so check first whether a narrower feature covers the job.

| Need | Feature |
| :- | :- |
| Automating a web-based task in the browser | Claude in Chrome |
| Connecting Claude to structured tools and APIs | MCP |
| Isolating the filesystem and network access of Claude's Bash tool | Sandboxing |
| Driving a native app, a simulator or a tool with no API | Computer use |

Sandboxing and computer use have different trust boundaries. The sandbox applies to the Bash tool, while computer use runs on your actual desktop with access to the apps that you approve.

If computer use is the right fit, your operating system decides where you can run it.

- **macOS 14 or later:** the Claude Code CLI can list the built-in `computer-use` server in `/mcp`, provided that the session is interactive, you're authenticated through claude.ai and your plan includes the feature. That means Pro, Max or Ultra, or the public beta on Team and Enterprise, which also needs v2.1.336 or later and an Owner's approval.
- **A Mac below macOS 14:** the CLI's `/mcp` list won't show `computer-use`.
- **Windows:** the CLI has no computer use, so go to the Desktop app.

The Desktop app offers the same capability on macOS and Windows. It adds a graphical settings page, where a toggle in Settings enables the feature.